**Q: Got `model_context_window_exceeded` from Claude. Same thing as hitting `max_tokens`?**

They are separate stop reasons tied to separate limits. In the Claude Messages API, `stop_reason: "model_context_window_exceeded"` means the response filled the model's context window. `stop_reason: "max_tokens"` means the response reached the `max_tokens` value that you set in the request.

When you see `model_context_window_exceeded`, treat the response as truncated. In Python, given a `response` from `client.messages.create`:

```python
if response.stop_reason == "model_context_window_exceeded":
    print("Truncated: the response filled the context window")
```

If your code only flags `max_tokens` as a cutoff, add this value too. A request that enables Resumable Messages (beta), where one turn can span several requests, uses that feature's handling for this stop reason instead.